**Claude Tag admin settings: tabs and roles**

Claude Tag admin settings were reorganized in the Claude Code 2.1.302 release of October 16, 2026. Claude's access was split into four tabs: Bundles, Connectors, Skills and plugins, and Channels. The Roles page in organization settings changed too. Roles created for Claude Tag channel managers were grouped in a collapsed section placed below the organization's own roles.